Priya runs communications at a literacy nonprofit. Last quarter she sent the same twelve charts to trustees, donors and tutors, and nobody found the number they were looking for. This time she is building the charts with Claude from an uploaded spreadsheet of program statistics.

Before finalizing any visualization, she should decide who the primary audience is and have Claude emphasize the metrics that match that group's priorities. Stakeholders care about different data stories. Board members want financial health and risk indicators, while staff and volunteers respond to program performance and participant feedback.

Priya gives Claude context about her audience, the decisions the charts will inform and the patterns she wants surfaced, because audience context shapes both the complexity and the emphasis of the visualizations. To get a working Excel dashboard with formulas and charts, she also makes sure code execution and file creation is enabled in settings.